**Q: The launch reviews I'm getting from the product-legal plugin feel too cautious for us. How do I adjust it?**

Change the configuration. The plugin's cold-start-interview skill, in Anthropic's claude-for-legal repository, says a review that feels too cautious, too loose or wrongly framed is usually fixed there. For a quick change, edit `~/.claude/plugins/config/claude-for-legal/product-legal/CLAUDE.md` directly. For a full re-interview, run:

```
/product-legal:cold-start-interview --redo
```

To re-check what's connected, run:

```
/product-legal:cold-start-interview --check-integrations
```

According to the skill, the settings people tune most often are the risk calibration tables (what blocks versus what ships), the review framework categories and the escalation matrix.